Connected tools such as Gmail, Google Calendar, Google Docs and Slack are available to Claude in voice mode, the spoken conversation feature of the Claude apps. They work the same way as in text chat and follow your plan's rules: the Free plan can connect one tool, and paid plans can connect more. You might ask Claude to catch you up on email, check the calendar before a meeting or summarize a thread. Not every result can be shown on screen in voice mode, and using several tools at once can add a short delay.